**Q: I'm new to provisioning skills for Claude in Word and Excel. I wrote several paragraphs of description for each, figuring it only matters when the skill gets used. Any harm?**

There is a cost, and it isn't limited to the times a skill is used. When a bootstrap endpoint returns admin-provisioned skills to Claude for M365 on a third-party deployment (Bedrock, Vertex AI, Foundry, or an LLM gateway), the add-in sends the name and description of every skill that it keeps to the model with each request. Long descriptions therefore add to the size and cost of every request. Keep each `description` short.

Keep the skill files small as well. The add-in holds every skill that it loads in memory.